An invoicing service has a small backend that wakes up only when it receives an HTTP notification that the agent has paused. It then fetches pending requests and replies. Lately some customer lookups never get served, and no notification shows up in the logs.

The notification is the `session.status_idled` webhook of Claude Managed Agents, and the affected sessions were created with async tools, which let the agent go on working while its tool calls are outstanding. Such a session stays `running` while anything else can continue, so the webhook might never fire for a call that waits on the backend. Webhooks alone are not enough here. The team has two ways to close the gap: hold an event stream open for the session, or also list the events of sessions whose status is `running`. Either way, the backend answers each call once it sees the tool-use event.